**Whose login, and who decides what the assistant does?**

Henrik manages sales operations at an equipment rental business. A colleague wants an AI assistant to work with the company's website visitor data, and Henrik has two questions first: which login the assistant would work under, and who sets its limits.

The Leadfeeder connector for Claude, listed in the Claude marketplace on claude.com, answers both in one sentence: "You sign in with your own Leadfeeder account and stay in control of what the assistant can do." The colleague would therefore choose "Add to Claude" on the listing and log in with a Leadfeeder account of their own. The statement about control is the listing's claim. It matters to Henrik because the connector's tools change data as well as read it: alongside `get_company` there are `create_list`, `delete_list` and `delete_tag`.